`cannot_remove_last_member` is an error code of Remove User, the beta Claude API endpoint at `DELETE /v1/organizations/users/{user_id}` that removes a member from an organization. It is returned with HTTP status 400, and the code itself appears as the value of `error.details.error_code` in the response body. The endpoint can return the general HTTP errors as well.